A single call can cover both a policy decline from Claude Fable 5.2 (`claude-fable-5-2`) and the follow-up by a different model. The Go application calls `client.Beta.Messages.New` once, and if the request is declined, the model listed as the fallback, for instance `anthropic.ModelClaudeOpus4_8`, serves it again inside that call. This beta capability of the Claude Go SDK is called server-side refusal fallback and is set through the `Fallbacks` parameter. Its documented availability is limited to two platforms, the Claude API and Claude Models on Google Cloud (Anthropic managed); other platforms use a client-side middleware.